Getting answers about ongoing work that are grounded in a team's own workspace is one of the uses that the Claude Marketplace attributes to Linear. In this product development system for engineering, product, and design teams, a user asks a question about work in progress and receives such an answer, according to Linear's listing, which calls the capability "Find answers quickly."